A founder who wants to hand over a CSV or export and get back a charted, narrative HTML write-up of notable findings and changes has a ready pattern in Claude Managed Agents. Later the agent can run every week on a new export as a scheduled deployment, move into Slack following the `slack_data_bot` cookbook, or have its report embedded in the founder's app. The launch-your-agent skill's examples bank names this archetype "Data analyst" and traces it to Anthropic's `data_analyst_agent` cookbook.